**Q: If my profile says I'm weak in a couple of subjects, bar-prep-questions will lean toward them in MBE mode, but only if they're on my exam. Do I have that right?**

You do. In MBE (multiple-choice) mode, the bar-prep-questions skill in the law-student plugin of Anthropic's claude-for-legal repository weights questions toward weak subjects "within the subjects actually tested on the student's exam."

The skill's example uses the profile at `~/.claude/plugins/config/claude-for-legal/law-student/CLAUDE.md`. If that file says you are weak on Evidence and Civ Pro, 60% of questions come from those two subjects. A weak subject that your exam doesn't test falls outside the weighting.